**As a tenant admin in Claude for Government, can I get one key that reads usage for all our organizations? And if an organization turns it off, does its usage vanish from my view?**

The setting you want is **Tenant usage keys** on the admin portal's **Config** page, off by default. It lets tenant administrators create keys that read usage and estimated cost across organizations.

Saving the setting as off for an organization excludes that organization from what the keys read, unless the tenant has locked the setting on. The exclusion affects the keys: turning the setting off doesn't hide the organization's usage from tenant administrators. Saving **Analytics API** as off for an organization can exclude it from these keys as well.